A redlining prompt for Claude can spell out the format of the marked-up contract, as in this example:

```
Create a new file that is an exact copy of the contract with track changes enabled. The redlines should show deletions (strikethrough red text) and insertions (underlined colored text). Use a script to create real comments or suggestions in the margins of the doc for each edit explaining the issue.
```

This wording asks Claude for a separate copy, a distinct visual style for removed and added text, and real margin notes that give the reason behind every edit.